**The `allow` attribute on the Zoom Cobrowse agent iframe**

The `allow` attribute on the agent portal iframe, in the Cobrowse SDK get-started guide of the partner-built Zoom plugin for Claude, lists five permissions: `autoplay`, `camera`, `microphone`, `display-capture` and `geolocation`. Each is followed by `*` and a semicolon. The guide says the attribute must include all of them.

```html
<iframe 
  id="agent-iframe"
  width="1024" 
  height="768"
  src=""
  allow="autoplay *; camera *; microphone *; display-capture *; geolocation *;"
></iframe>
```